`sandbox.excludedCommands` entries name commands that Claude Code runs outside its Bash sandbox, but shell syntax can keep a call inside. Claude Code can keep a call sandboxed when it has a command substitution, a subshell, a control-flow block such as `if` or `for`, or a redirection. A `<<EOF` heredoc counts as a redirection, and so does this:

```bash
docker build . > build.log
```

A redirection that only duplicates a file descriptor, as `2>&1` does, doesn't count.